The Claude Partner Network gives its members access to four role-based Claude certifications. They are Claude Certified Associate: Foundations, Claude Certified Developer: Foundations, Claude Certified Architect: Foundations, and Claude Certified Architect: Professional. Three roles appear in these titles: Associate, Developer and Architect. Architect is the only one of the three that appears twice, once as Foundations and once as Professional.